**Choosing a metric in the Common Room manager-report skill**

The manager-report skill in the partner-built Common Room plugin (GitHub repository anthropics/knowledge-work-plugins) helps sales managers see how their teams use Common Room. Its answers come from `commonroom_query_analytics`, which totals on the server, and each metric accepts only certain groupings.

Two metrics describe work on records. `contactsResearched` counts the contacts a rep viewed, opened the profile of, copied an email address or phone number from, or emailed. `recordsActioned` counts the records a rep messaged, sent somewhere, changed segment status on, or completed a task for. Either one groups by `rep`, `team`, `segment`, or a pair of those.

Four metrics describe tasks. `tasksMarkedDone` and `tasksDisqualified` count the segment tasks a rep completed or disqualified, and they share the groupings above. `tasksOpen` and `tasksAssigned` count tasks assigned now, taken from the latest daily snapshot. They group only by `rep` or `team` and accept `time.asOf`.

Adoption has its own pair. `repsActive` counts reps with any action or page view, and `repCount` counts the reps covered. Both use the empty grouping `[]`, and `repCount` also groups by `team`.

The most flexible metrics are `actions`, a count of actions, and `records`, a count of distinct records. Both are narrowed by `repMetrics` and group by any of rep, team, segment, sepDestination, repMetric, actionType, recordType, month or week. `filters.repMetrics` and `sepDestinations` are valid with these two metrics alone. Passed with any other metric, they produce the error "applies only to repAction metrics".